**A new Billing member takes over an app that a former colleague approved**

Say the Admin who approved an app has left, and a colleague now handles spending. Nothing needs to be approved again, because the link was made for the entire Claude organization and survives the departure. With the Admin or Billing role, the colleague can see this month's cost for the app and set a spend cap for it. To unlink, they click the app, click **Unlink**, and confirm in a dialog box. All of this sits on the Claude Console's Linked platforms page, where customers manage Linked billing (beta) connections on Claude Platform.